A developer asks Claude in a Slack channel to call a public weather API, and the request doesn't get through. She hunts for a setting that simply opens the internet.

Claude Tag settings have no open-internet switch, and a channel's sandbox reaches only allowed hosts. For one public API, an Owner or a Claude Tag admin adds its hostname as a domain to an access bundle, the set of credentials and domains that applies to the channel.

For broad web access, an Owner pins an environment whose network access level is **Full access** on the scope, such as that channel.

Allow-all egress is a domain entry of this form:

```
*
```

It admits requests that go through Agent Proxy to any host, on the ports and with the methods the entry allows. For the weather API, adding the single hostname is enough.